Pricing, migration guides, architecture patterns, SDKs, the command-line interface (CLI), resource management based on Zoho MCP tools, and all of the platform's services: these are the topics that one Claude Code plugin's Skills cover for Zoho's full-stack serverless cloud platform, Catalyst. That coverage is what the plugin's own listing in the Claude plugin marketplace claims. The plugin is the platform's official one and is named Catalyst by Zoho.